**Worked example: teaching Claude a tool's calling style with `input_examples`**

A developer has defined a `get_weather` tool for the Claude API. Its JSON Schema requires `location` and leaves `unit` optional. The schema states the types, but the developer also wants Claude to see how a location is written and that `unit` can be left out.

The `input_examples` field serves this purpose. It shows Claude how to call a tool: when optional parameters belong in a call, which formats to use, and how nested inputs are structured. The field is an array of sample input objects, and it sits next to `name`, `description` and `input_schema`:

```json
{
  "name": "get_weather",
  "description": "Get the current weather for a location",
  "input_schema": {
    "type": "object",
    "properties": {"location": {"type": "string"}, "unit": {"type": "string", "enum": ["celsius", "fahrenheit"]}},
    "required": ["location"]
  },
  "input_examples": [{"location": "San Francisco, CA", "unit": "fahrenheit"}, {"location": "New York, NY"}]
}
```

The San Francisco sample includes the optional unit, and the New York sample omits it. Nothing else in the request changes, because `input_examples` is an ordinary field of the `tools` entry and needs neither a beta header nor the beta namespace.

Before shipping, the developer checks both samples against `input_schema`. An invalid example usually draws a 400 from the API, but the check does not always run; a schema that uses `pattern` is one case where it may be skipped.

Finally, the developer budgets for tokens. An example with a few flat values adds about 100 prompt tokens, so these two add roughly 200. A single example with nested objects would add about 200.